Three Fable models (`claude-fable-5`, `claude-fable-5-1`, `claude-fable-5-2`) and four Mythos models (`claude-mythos-preview`, `claude-mythos-5`, `claude-mythos-5-1`, `claude-mythos-5-2`) work with sessions where one agent coordinates others. So do two Haiku models (`claude-haiku-4-5-20251001`, `claude-haiku-5-5`), four Sonnet models (`claude-sonnet-4-6`, `claude-sonnet-5`, `claude-sonnet-5-5`, `claude-sonnet-5-6`) and seven Opus models (`claude-opus-4-5-20251101`, `claude-opus-4-6`, `claude-opus-4-7`, `claude-opus-4-8`, `claude-opus-5`, `claude-opus-5-5`, `claude-opus-5-6`). Together these 20 IDs are the supported models for multiagent orchestration, a beta feature of Claude Managed Agents.